**Which stops make my follow-up `user.message` dangerous for work that's still running on the primary thread?**

Only one kind. In a Claude Managed Agents (beta) session with async tools, your next message ends scripts on the primary thread after another `exhausted` error from outside a model request, that is, a `session.error` with `retry_status` type `exhausted` that no other kind of stop covers. Normally the message ends scripts only if it comes before the thread goes idle, and a script that waits only on you stays open. Those conditions don't apply when the error comes as the thread starts to run again.

After a refusal, a `billing_error`, the tool use or compaction limit, or another `exhausted` error from a model request, a message leaves scripts open. At the budget, it gets a 400 error.